Between meetings, a nonprofit's program director wants a quick sense of how much happened while she was out and how widely her summary looked, without counting entries herself.

The digest skill in Anthropic's Enterprise Search plugin has Claude close each digest, its structured summary of recent activity across connected tools, with summary stats. The template is:

```
---
[X] action items · [Y] decisions · [Z] mentions · [W] doc updates
Across [N] sources · Covering [time range]
```

The first line gives four counts: action items, decisions, mentions and doc updates. The second line gives the number of sources and the time range covered. By reading the last two lines of the digest, the director sees how many items need her action, how many decisions were made, and which period the figures describe.